Rows in `results.jsonl` and JSON trace files record everything an eval of a Claude app measured, yet the claude-api skill does not present them to the user as the result. It also rules out writing a custom HTML page by hand. Instead, the build-eval workflow runs one of two report builders, the full `build-report.mjs` or the lite `build-report-lite.mjs`, with `node` or `bun`, and the page that comes out, `report.html`, is the deliverable. On a machine lacking both runtimes, a markdown table replaces it.